**Q: I watched a colleague mention the Claude Academy nonprofit tutorial on AI policy. I assumed Claude just gives the fundraiser a generic yes or no about sharing donor info. Is that how it goes?**

Not quite. In "Claude for nonprofits in action: AI policy," the answer comes from the organization itself. When the development associate asks whether she can put the donor list into Claude, or asks about connecting tools, Claude consults her nonprofit's own AI use policy and reports back what that policy says. So the guidance she receives is her employer's rules as Claude reads them to her, rather than a blanket verdict. She then goes ahead with connecting the tools and sharing the list.